**Typing into a field that was never selected**

Take a turn with a click on a search box, some typed text, and a key press. The typing makes sense only if the click worked, since Claude laid out the sequence expecting each step to succeed before the next. If the click fails, your application should stop executing at that point, leaving the typing and key press unrun, while still returning a result for all three calls. When nothing fails, the calls simply run from first to last. Claude Platform's computer use toolset (`computer_toolset_20260801`) calls such a multi-call turn a batch action.